**We're a Teams shop, not Slack. Which chat app does Anthropic's legal plugin come set up for?**

Slack is the included one. The Legal Productivity Plugin in Anthropic's knowledge-work-plugins repository includes a Slack MCP server for its chat category, which the plugin's files write as the placeholder `~~chat`. Microsoft Teams appears in the plugin's connector table as another option for that category. The plugin describes its workflows by category and not by product, and any MCP server in a category works, so `~~chat` refers to Teams if a Teams MCP server is what the user connects.